A developer runs sandboxed git commands from a subfolder of a repository whose working tree belongs to a different user account. He wants git inside the sandbox to trust the top of that repository.

Anthropic Sandbox Runtime (srt) provides `git.safeDirectories` for this. It lists directories that git should treat as `safe.directory` inside the sandbox, where the working tree is owned by another user. A typical entry is the repository top level when the command runs from a subdirectory, which is his situation.

```json
"git": { "safeDirectories": ["/work/repo"] }
```

srt injects the setting through `GIT_CONFIG_*` environment variables. The option grants no write access of its own, so listing `/work/repo` there doesn't make the folder writable; write permission is a separate matter for the filesystem settings such as `allowWrite`.